**Q: Our remote Mac has an MDM policy for Claude Code, we deliver server-managed settings, and there's a managed settings file too. In Claude Desktop SSH sessions, most keys from the file are ignored. Don't these combine?**

Not by default. When a remote machine gets server-managed settings or has a Claude Code MDM policy, Claude Code selects one managed source by rank and ignores most keys in lower-ranked sources.

To apply every managed source, set this in the highest-ranked source that you deploy:

```json
{
  "managedSourcesBehavior": "merge"
}
```

Because your machine has an MDM policy, set the key in that policy too, since a session can run without your server-managed settings. Confirm that merging is safe for your combination of sources before you turn it on.